**Which Anthropic SDKs accept a plain list of middleware when the client is built, and is the key named the same in each?**

Five SDKs use a list: Python, TypeScript, Ruby, PHP and C#. Four of them call the setting `middleware`, and C# calls it `Handlers`. With `first` and `second` as your two middleware, each of which runs around the SDK's requests and responses, the forms are:

- Python: `middleware=[first, second]`
- TypeScript and Ruby: `middleware: [first, second]`
- PHP: `'middleware' => [$first, $second]`
- C#: `Handlers = [first, second]`

Pass every middleware at client creation. List order matters, because middleware runs in the order registered and each one wraps the one after it.